About 15 minutes of running time and a finished `multiqc/multiqc_report.html` file are the expected results of testing version 3.22.2 of an RNA-seq pipeline with Nextflow. Those expectations come from the reference page in the nextflow-development skill, part of Anthropic's Bio-Research plugin, and the pipeline in question is nf-core/rnaseq. The report file is the QC summary of the run. To launch the test, use this line:

```bash
nextflow run nf-core/rnaseq -r 3.22.2 -profile test,docker --outdir test_rnaseq
```